`get_model_customization_job` is the `boto3` method for looking up an Amazon Bedrock finetuning job. The August 2024 Claude Cookbook tutorial for Claude 3 Haiku calls it on the `bedrock` client, passes the job's name as `jobIdentifier`, and reads the `"status"` key of the result to check on the job while it trains:

```python
bedrock = boto3.client(service_name="bedrock")
job_name = "anthropic-finetuning-cookbook-training"

status = bedrock.get_model_customization_job(jobIdentifier=job_name)["status"]
```